**Q: Which model string do I put in my Claude API requests to get off Claude Opus 4.5?**

Replace the Claude Opus 4.5 model ID with the one named in Anthropic's November 23, 2026 deprecation notice. A model ID is the string in a request that selects the model.

Old:

```
claude-opus-4-5-20251101
```

New:

```
claude-opus-5-5
```

These two IDs are for the Claude API. Other platforms use their own model IDs, so an app that reaches Claude through Amazon Bedrock or Microsoft Foundry, for example, needs that platform's ID. On the Claude API, make the change before January 22, 2027, when Claude Opus 4.5 retires and requests to it fail. The migration guide lists the other changes to test before retirement.